`isVideoOff = true` is the join setting that, according to the Zoom plugin's Windows Meeting SDK guide, leaves a bot's video off by default when it enters a meeting. The guide, part of a partner-built plugin in Anthropic's knowledge-work-plugins repository, notes this in its advanced bot example. There the video code makes no call to turn video off and only registers a listener on the `IMeetingVideoController`:

```cpp
IMeetingVideoController* videoCtrl = meetingService->GetMeetingVideoController();
videoCtrl->SetEvent(new VideoEventListener());
// Video off by default when joining with isVideoOff = true
```